A grant writer copies Claude's drafts into a word processor and worries about two things: that hidden labeling makes the prose worse, and that she will find a visible tag to delete before submitting. Neither happens with Claude's embedded text watermark. When a supported Claude model generates text, it weaves an imperceptible watermark directly into that text. She won't see it, and it doesn't change the meaning, quality, or readability of the response. Because the watermark is part of the text, pasting a draft into another program carries it along, and it may persist through some editing. There are limits. Text that has been heavily edited, paraphrased, translated, or mixed into other writing may no longer carry a detectable mark, and a very short passage may give too little text for a reliable signal.